`await Run(call)` inside the event loop of a C# Claude Managed Agents client (beta) holds up the loop until the custom tool finishes and its result is sent. `Approve`, which asks a person or applies a rule, does the same when called inline. (`Run`, `Approve` and `Confirm` are helpers you write.) Such a loop answers one call at a time.

```csharp
await foreach (var e in stream.Enumerate())
{
    string? permission = e.EvaluatedPermission?.Raw();
    if (e.Value is BetaManagedAgentsAgentCustomToolUseEvent custom && permission == "allow")
        await Run(custom);
    else if (e.Value is BetaManagedAgentsAgentToolUseEvent call && permission == "ask")
        await Confirm(call.ID, Approve(call.Name, call.Input));
}
```

Move slow tools and approvals into their own tasks so that reading continues.